**Review checklist before sharing a Claude skill**

Check a skill against these rules from Anthropic's "The Complete Guide to Building Skills for Claude". Frontmatter means the YAML fields at the top of the skill's main file.

**Files and names**
- The main file is spelled exactly `SKILL.md`. Case matters, so `skill.md` and `SKILL.MD` are rejected variations.
- The folder uses kebab-case, as in `notion-project-setup`, and has no spaces, underscores or capital letters.
- No README.md sits inside the skill folder, because documentation belongs in SKILL.md or references/. A skill distributed via GitHub still calls for a repo-level README written for human users.

**Description field**
- It covers both required parts: what the skill does, and the trigger conditions for using it.
- It runs under 1024 characters and has no XML tags (< or >).
- It names specific tasks a user might say and, where relevant, file types.
- It follows the suggested order of what it does, when to use it, and key capabilities.

**Security**
- No XML angle brackets appear anywhere in the frontmatter.
- The skill's name includes neither "claude" nor "anthropic"; both are reserved.
- The guide's stated reason is that frontmatter appears in Claude's system prompt, so malicious content could inject instructions.

**Optional fields, if present**
- `license` is for open-source skills, commonly MIT or Apache-2.0.
- `compatibility` is 1-500 characters long and states environment requirements, for example the intended product, required system packages or network access needs.
- `metadata` accepts any custom key-value pairs. The suggested keys appear in the guide's example:

```yaml
metadata:
  author: ProjectHub
  version: 1.0.0
  mcp-server: projecthub
```